**Q: We run our Claude Enterprise MCP tunnel with Docker Compose on a few machines. I figured setup should be rerun on each one to keep them consistent. Is that right?**

No, run setup only on the first host. On an added host, setup can add a second certificate authority (CA) to the tunnel, and it can replace that host's certificate.

When an added host needs a certificate, for example after its `data/` directory was lost, you copy it in. Copy the certificate from the first host, or, if you use your own server certificate, copy that one in with the command from the certificate setup procedure.